**Three places to anchor the cache before adding a rule**

A Claude Messages API application that expects to add rules during a session first picks the last block that never varies between requests. Candidates are the final tool definition, the end of the top-level `system` field, or a settled turn in the message history. `cache_control` goes there. Any new rule is then appended later in `messages`, beyond the cached prefix, where it cannot alter the prefix hash, and the request still reads from cache. The entry that carries such a rule is a mid-conversation system message, `{"role": "system"}`, on models that support the feature.